**My understanding is that a single admin query is enough to see which chains are switched off in our TRES org. Is that how the Claude Code plugin handles it?**

Yes. When a user asks which platforms are disabled, the tres-settings-management skill in the TRES Finance plugin for Claude Code tells Claude to run one query against the TRES MCP GraphQL API:

```graphql
query { admin { disabledPlatforms } }
```

A platform here is a blockchain or exchange, and `disabledPlatforms` lists those with collection fully disabled. The skill instructs Claude to present the result as a clean list, and to group it by chain family if there are many results.